**Troubleshooting: a cleanup script cannot find its delete method (Anthropic TypeScript SDK)**

**Symptom.** A script written with the Anthropic TypeScript SDK calls `delete` on several resources under `client.organization`, and some of those methods are missing.

**Cause.** The method name differs by resource, and one resource has no such method at all. In what follows, `{ ...params }` is the request's parameter object.

**Plugins use `delete`.** Find them with `client.organization.plugins.list({ ...params })`, a GET to /v1/organizations/plugins that returns a `PluginsPageCursor`. Then call `client.organization.plugins.delete(pluginID)`, which sends DELETE /v1/organizations/plugins/{plugin_id} and returns a `DeletedPlugin`.

**Telemetry destinations also use `delete`.** `client.organization.telemetryDestinations.list({ ...params })` returns a `TelemetryDestinationsPageCursor` from GET /v1/organizations/telemetry_destinations. `client.organization.telemetryDestinations.delete(destinationID)` returns a `DeletedTelemetryDestination` from DELETE /v1/organizations/telemetry_destinations/{destination_id}.

**Plugin installation settings use `remove`, with the target as the first argument.** The target is the final part of /v1/organizations/plugins/{plugin_id}/installation_settings/{target}.

```ts
// DELETE -> DeletedPluginInstallationSetting
await client.organization.plugins.installationSettings.remove(target, { ...params });
```

If the setting should be changed and kept, `update(target, { ...params })` posts to that path and returns a `PluginInstallationSetting`.

**RBAC roles cannot be deleted through the SDK's listed methods.** For role-based access control roles, `client.organization.rbacRoles` offers `retrieve(rbacRoleID)`, which returns an `RBACRole` from GET /v1/organizations/rbac_roles/{rbac_role_id}, and `list({ ...params })`, which returns an `RBACRolesPageCursor` from GET /v1/organizations/rbac_roles. Create and update are absent as well, so the script should drop that step.